Harvest week at an apple orchard is planned by an agent that matches picking crews to ripening blocks. The manager opens the app at dawn, finds no commentary since last night, and can't tell how far the plan has come.

Silence of this kind can occur with async tools in Claude Managed Agents (beta, header `managed-agents-2026-04-01`). The client receives the agent's text as `agent.message` events, but text written in the same response as a script or a wait might produce no such event. While scripts are open, the client can raise the chance of a report by asking for one directly. A "Status" button could send a `user.message` reading "Report which blocks are scheduled and which remain." This makes a report more likely without making it certain, and the reply might not come until a script gives output.